**Five times done, ten times to come**

At least five past repetitions of a task and at least ten more expected: when both hold, writing a skill for Claude makes sense, in Anthropic's view. The check keeps authors away from speculative skills and points them toward problems they encounter regularly. It appears in Anthropic's guide "How to create Skills," which covers custom instructions written in a SKILL.md file, under the practice named "Start with use cases."